**Why a skill's events can be missing from a `claude_skill_*` filter**

Someone who filters Anthropic's Compliance API activity feed for skill creation, deletion, enabling, disabling, new versions, served-version changes, security scans or scan overrides will miss any skill that works as a plugin. Those events carry plugin names instead, so `claude_skill_created` becomes `claude_plugin_created` and `claude_skill_deleted` becomes `claude_plugin_deleted`. A replacement of such a skill appears as `claude_plugin_version_created`, the same type used for its new versions. Requesting both names covers both kinds of skill:

```
GET /v1/compliance/activities?activity_types[]=claude_skill_created&activity_types[]=claude_plugin_created
```